To switch models in the middle of a chat or a Cowork task, people in third-party deployments of Claude Desktop looked below the message box from 2026-12-04. Anyone changing a folder or permissions in a Cowork task found those pickers in the same place. The row that gathered them was part of the message box change in v18.35363.2.